**Walkthrough: a semester-long lecture planner on the Claude API**

A teaching tool keeps one very long conversation per course, in which Claude plays a curriculum assistant and drafts lecture slides. It is moving from an earlier model to a Claude 4.6 model. The old version ended some requests with a prefill, a partial assistant message for Claude to continue.

**History.** Past assistant replies stay in the conversation. The loss of prefill support on Claude 4.6 and later models and Claude Mythos Preview covers the last assistant turn only, and earlier models still accept prefills. Better intelligence and instruction following make most prefills unnecessary anyway.

**Role reminders.** The tool used to prefill a reminder of the course and Claude's role from time to time, a technique known as context hydration. That reminder now goes into the user turn. Should the planner grow into a more complex agentic system, the team can consider offering the context through tools, exposed or encouraged based on a heuristic such as the number of turns, or supplying it during context compaction.

**Slides.** Claude's latest models, Claude 4.6 among them, create presentations, animations and visual documents, usually usable on the first try. The request spells out the design goals:

```text
Create a professional presentation on plate tectonics. Include thoughtful design elements,
visual hierarchy, and engaging animations where appropriate.
```

**Cut-off output.** If a reply breaks off while the instructor is reading it, the next user message says the response was interrupted, quotes its final text and asks Claude to continue from there. In the tool's background error handling, where starting over has no UX penalty, it retries the request.